**Help desk questions about Claude Desktop, November 2026 releases**

**Why did a Mac not restart to finish an update?**
From v5.11492.0 (2026-11-12), the update restart on macOS also waited while the keychain was locked, for up to 72 hours. This applied with no number set in `autoUpdaterEnforcementHours` and `installedUpdateEnforcementHours`. With a number set, a locked keychain caused no delay.

**Why did some users see a warning about tab settings while others did not?**
The warning concerned the managed keys `coworkTabEnabled`, `chatTabEnabled` and `chatAdvancedFileAnalysisEnabled`. Version 5.11492.0 and later showed users nothing in the app. Versions 4.16336.0 to 5.1231.2 could still display it from November 17, 2026 while one of the three remained set. On the newer versions, the keys still appeared in logs and in the diagnostic report.

**Why did an imported session continue without asking for confirmation?**
Where `claudeAiImport` used `automatic3pImport`, most Cowork and Chat sessions copied by v5.11492.0 or later continued with no prompt to confirm.

**Which mode did an imported scheduled task get?**
A task that had been on Auto or on Skip all approvals arrived on Auto, subject to `autoModeEnabled`. A Cowork task needed that key set to `true`. A Code task needed only that the key not be `false`.

**Why did a shell command in Chat or Cowork run past three minutes?**
Version 6.6395.0 (2026-11-17) raised the limit to 600 seconds. Earlier versions stopped a command after about 3 minutes when `mcpToolTimeoutSec` was unset. If the organization set that key to a value below 600, the lower value applied.